In its old code, a construction-scheduling agent appended each summarizing response to its message list and carried on. After the move to conversations stored by the API, that trick fails.

A message thread is append-only, so earlier turns cannot be swapped for a summary. The response carrying the `compaction` block from threshold compaction (beta, headers `message-threads-2026-08-12` and `compact-2026-01-12`) is also never stored, so there is nothing to append and continue from. The route is a new thread that begins with the summary.

One hazard applies to async tools, whose calls can still be running when the summary is written. If a supplier lookup is still in flight, the new thread cannot accept its result later. Check for running calls before restarting. Thread compaction is available on the Claude API, Claude Platform on AWS, and Claude in Microsoft Foundry.